**Skillfully time and cost savings: numbers?**

Two figures appear in Anthropic's case study on Skillfully, a recruiting company whose platform uses Claude to run AI job simulations. Employers using the platform realized, on average, a 50% reduction in hiring cycle time. They also saw a 70% decrease in the total cost to hire. Both numbers are the case study's reported averages across employers, so an individual employer's outcome is not guaranteed to match them. Take care not to swap them: the 50% figure concerns time and the 70% figure concerns cost.